An insurance company's engineering manager, Priya, has to move a very large old codebase to a new framework, and she also wants an agent that works through several internal tools in sequence. She is looking for one model her team can use every day for both jobs.

Anthropic calls Claude Opus 5.5 the "Daily driver for agentic coding and enterprise work." Its listed uses cover both of Priya's needs: long-horizon coding and large migrations, and multi-step agents across enterprise tools and data. On the Claude Platform, Opus 5.5 input costs $4 / MTok (per million tokens) and output costs $20 / MTok. With prompt caching, cache reads are $0.20 / MTok and cache writes are $5 / MTok, both reflecting a 5-minute TTL (time to live). Ten MTok of uncached input and two MTok of output would come to $80.